Readers assessing a company's "go-forward" business should not have to subtract a departing segment by hand. To spare them that arithmetic, the S&P Global plugin's tear-sheet skill adds a one-line note under the segment table in corporate development and investment banking/M&A tear sheets, giving pro-forma revenue and revenue mix without the divested segment. More generally, once a divestiture of a segment or business unit has been announced and is pending, the segment table marks it with a footnote or parenthetical. Both instructions make up Content Quality Rule 14.